After seeing an edited reference image, a user has three ways forward at three prices. Proceeding to a Seedance reference-to-video (R2V) run with the edit costs about 480 credits and is the recommended option. Asking for a regeneration with prompt tweaks costs about 12 credits per retry. Dropping the edit and going back to the original reference adds no cost. The QuickDesign skill in anthropics/claude-plugins-community presents these as the picker for Gate 2, its approval step for a banana edit (a Nano Banana image edit).